**I merged two branches in my Claude Managed Agents loop into `if (event.isSessionError() || event.isSessionStatusTerminated()) break;` since both mean something ended. Any harm?**

Split them again, because the two events call for opposite handling. A session error doesn't necessarily end things: work can stay open afterwards, so report the error and keep streaming. Termination is the one to break on.

```java
if (event.isSessionError()) {
    System.out.println("\n[Error]"); // work can stay open, so keep streaming
} else if (event.isSessionStatusTerminated()) {
    break;
}
```

With your merged condition, the Anthropic Java SDK loop exits on the first error event and stops reading a session that may have more events coming. The loop's other exit is an idle event whose stop reason is not `requires_action`, the reason that signals the session is waiting on your client.